When a security leader asks what to question vendors about and what good agentic AI governance looks like in practice, Anthropic points to four controls that it says matter. It calls them governance primitives: scoped permissions, egress control, telemetry routing and admin-paced rollout. Both the practical standard and the vendor questions are topics of its on-demand webinar "Secure the Advantage: A CISO's Guide to Agentic AI".